**The Agent Proxy's own calls to Anthropic**

Claude Code's self-hosted Agent Proxy makes calls to Anthropic on its own behalf, apart from the session traffic it handles. It calls for tokens using its key, the Agent Proxy key that identifies it to Anthropic. It sends heartbeats, and it calls for the certificate authority (CA) certificate for the GitHub relay. Claude Code's download of the proxy belongs to this same path to Anthropic.